**The `thinking_tokens` number looks too big for the thinking text I got back in the TypeScript Agent SDK. Is that a bug?**

That gap is expected. On the `Usage` type, `output_tokens_details.thinking_tokens` measures the raw reasoning the model produced, and that raw reasoning can run longer than the thinking text included in the response body. Counting the text you can see may therefore give a smaller figure.

The number is also not an exact record of generation. To produce it, the API re-tokenizes the raw reasoning text, so the result can be a few tokens away from the count the model actually generated. Use it for observability and rely on `output_tokens` as the authoritative total. The `output_tokens_details` field needs TypeScript SDK v0.3.228 or later.